# Five habits to check when reusing an existing OAuth client with Claude Platform OAuth

Code written for another provider may carry assumptions that don't hold for a `billing:attribution` connection, the kind that bills a customer's Claude organization. Claude Platform OAuth is a Beta Service and might not be suitable for production use.

| If your client does this | Claude Platform OAuth does this |
| --- | --- |
| Repeats `scope` when refreshing | Forbids `scope` on a billing refresh. Send `grant_type=refresh_token`, `refresh_token`, and client authentication to `https://auth.claude.com/v1/oauth/token`. |
| Keeps one refresh token forever | Accepts each refresh token once and returns a new `refresh_token` to replace it. |
| Checks that the returned scope equals the requested one | Returns `workspace:inference` on both grants, with `token_type` `Bearer` and `expires_in` of `3600` or less. |
| Overwrites its stored record with each token response | Includes `connection_id` (such as `ocon_01HV9Z`) only on the `authorization_code` grant. |
| Registers a wildcard callback | Matches redirect URIs exactly, with no wildcards or prefixes. |

The fourth row can lose data quietly. A refresh response has no `connection_id`, so a full overwrite erases the ID that the revocation endpoint's `connection_id` parameter expects. Merge the fields instead.

The fifth row has one exception. A local-development URI registered with an asterisk for its port, like `http://localhost:*/callback`, matches any port. Plain HTTP is allowed only for local-development URIs on `localhost`, `127.0.0.1`, or `[::1]`, and everything else needs HTTPS.

Revocation deserves a look too. A `POST` to `https://auth.claude.com/v1/oauth/revoke` carries client authentication plus exactly one of `token`, `connection_id`, or `user_profile_id`, so a client that can send only tokens misses two options. If the client always attaches `token_type_hint`, leave it: the parameter is accepted and ignored.